Most activity types in the Compliance API Activity Feed (`GET /v1/compliance/activities`) will never show a position in the beta transparency log, so its absence there is normal. Positions belong to Access Transparency events alone, whose types are `anthropic_access` and `cmek_preserve`. Once such an event has an entry (a leaf) in the log, the feed reports where it sits as an integer under the key `transparency_log_leaf_index`.